**A technique says it works on Claude Opus 5, and I run Claude Sonnet 5**

*Same generation, so I can assume it carries over, yes?*

No. When a technique in Anthropic's prompting best practices guide names a particular model, treat it as measured on that model. A tip tied to Claude Opus 5 tells you about Claude Opus 5. Before you apply it to Claude Sonnet 5 or any other model, test it against your own evaluations.

Techniques that name no model are a different case. Those apply to current Claude models, which include Claude 4.6 and later models and Claude Haiku 4.5. So the check is simple: look for a model name in the technique, and if it isn't the model you use, evaluate first.